Telling apart the IDs involved in creating a federation rule on the Claude API comes down to reading their first characters. In Anthropic's sample call to `POST /v1/organizations/federation_rules` (Create Federation Rule, beta), the request references three existing objects: the federation issuer, whose tagged ID begins with `fdis_`; the service account, whose ID begins with `svac_`; and the workspace, whose ID begins with `wrkspc_`. The new rule itself is returned with an ID that begins with `fdrl_`.